**Q: Sessions in the Claude tab die with `SSL certificate verification failed (UNABLE_TO_VERIFY_LEAF_SIGNATURE)`. What does that mean in plain terms? We're on Claude Desktop with a gateway.**

Claude Code couldn't find the certificate authority (CA) that issued your LLM gateway's certificate, so sessions in the Claude tab of Claude Desktop on third-party (3P) fail. Two different situations produce the same message:

- The gateway doesn't send its intermediate certificate.
- The certificate comes from a private CA that the device doesn't trust.

Inspect the certificates the gateway sends. If the intermediate that issued the gateway's certificate is missing, configure the gateway, or the load balancer in front of it, to send the full chain. A passing connection test in the app doesn't rule out a missing intermediate.